**Every follow-up message is being refused**

An application chatting with `claude-sonnet-5-6` over the Claude API hits one refusal, and from then on each new message also returns `stop_reason` equal to `refusal`. The cause is the earlier declined turn, which the conversation still contains. To break the pattern, the developer can delete that turn or reword it. When a retry on another model produced an answer, continuing the conversation on that model works as well. Applications that use message threads handle the problem by starting a different thread.